A nursing student named Amara has read three paragraphs on how blood moves through the heart and still can't keep the order of the chambers straight. More text isn't helping, and she wants to see the path laid out.

This is the kind of need that Claude's custom visuals in chat are meant for. The diagrams, charts, and interactive visuals that Claude builds in a conversation exist to assist with the user's understanding. Amara can ask Claude for a diagram of the flow and study it alongside the explanation.

The feature is in beta on Claude web and desktop. It won't give her an anatomical illustration of the sort an image-generation tool makes, since Claude doesn't generate photos or illustrations that way.